**Q: My MCP push stream dropped. How does my client know where to pick up again?**

It uses the cursor. In the Model Context Protocol (MCP) Events extension (SEP-3415, created 2026-10-05, status Final), push delivery runs over a long-lived `events/stream` request. Each event notification on that stream includes a `cursor` field, an opaque, server-defined value that marks the subscription's position after that event.

Your client tracks the latest cursor separately for each subscription. To reconnect, it sends a new `events/stream` request with the same subscription and its last known cursor.

Some event types do not support replay, and for those the server MAY send `cursor: null`, which leaves no position to resume from.